**We're building one approval queue for Claude Managed Agents. Do built-in, MCP and custom tools each need their own kind of reply, sent one by one?**

One reply type serves all three. A `user.tool_confirmation` event can point at an `agent.tool_use` event, an `agent.mcp_tool_use` event or an `agent.custom_tool_use` event. In every case `tool_use_id` holds the `sevt_...` ID of the event you are answering.

Batching works too: a single `events` request can hold several confirmations, so a reviewer who clears the queue can submit the decisions together. These two could travel in the same request:

```json
{ "type": "user.tool_confirmation", "tool_use_id": "sevt_abc123", "result": "allow" }
{ "type": "user.tool_confirmation", "tool_use_id": "sevt_def456", "result": "deny", "deny_message": "Read .env.example instead" }
```

Confirm only events whose `evaluated_permission` is `"ask"`, since any other confirmation is rejected with a 400.